**Q: I figure I have to create a GleanMark account before Claude can look up any trademarks. True?**

No. Public trademark research with the GleanMark plugin for Claude needs no account. An account matters for an additional set of abilities. When you are signed in with a GleanMark account, Claude can also run knockout searches, which are preliminary screens for conflicting marks, and it can read your own portfolios, clients and deadlines. These signed-in abilities work within your GleanMark plan, so the plan sets the limits. In short, research on the public U.S. trademark record works without signing in, while knockout searches and access to your own GleanMark data require a signed-in account.